# Decision guide: admitting requests to Claude apps gateway on Cloud Run

Claude apps gateway runs its own OIDC sign-in, and its Claude Code clients send no GCP token. Cloud Run's invoker IAM check therefore has to allow unauthenticated requests. While the check is still enabled, Cloud Run answers `403 Forbidden` before a request ever reaches the container. The right option depends on your organization's constraints.

| Situation | Choice |
| - | - |
| Nothing blocks the flag | Deploy with `--no-invoker-iam-check`, which disables the check and leaves no `allUsers` binding to manage |
| That flag is rejected with `invoker_iam_disabled is not currently available` | `constraints/run.managed.requireInvokerIam` is in force; use `--allow-unauthenticated`, which grants `allUsers` the `run.invoker` role |
| Domain Restricted Sharing, via `constraints/iam.allowedPolicyMemberDomains`, blocks that grant as well | Run the gateway on GKE, which exposes it at the network layer without an `allUsers` binding |

Whichever flag you pick, keep `--ingress` set so that the service stays limited to your corporate network.

## If you start from the reference assets

The `anthropics/claude-code` GitHub repository automates the Cloud Run track under `examples/gateway/gcp`. It holds `setup.sh`, an idempotent `gcloud` provisioner that runs from enabling APIs through the first deploy, and a `terraform/` version of the same deployment. Its `gateway.yaml.example` and the `Dockerfile` for the distroless runtime image serve GKE as well as Cloud Run.

Check their invoker default against the table. The assets grant `run.invoker` to `allUsers` by default, whereas the documented `gcloud run deploy` command passes `--no-invoker-iam-check`. In two other respects they match that command: ingress defaults to `internal`, and no load balancer is created. They are working examples, not a supported production artifact, so review and adapt them to your environment.